**I'm new to Zoom's APIs and want to look at the raw machine-readable spec for the healthcare part. Where does it live, and what host do I send requests to?**

The healthcare reference in the Zoom plugin for Claude (the partner-built plugin in Anthropic's knowledge-work-plugins repository) gives both addresses. It names the OpenAPI JSON document on Zoom's API Hub as the canonical specification of the Zoom Healthcare API, and it lists the base URL that the endpoint paths sit under:

```
OpenAPI JSON: https://developers.zoom.us/api-hub/healthcare/methods/endpoints.json
Base URL:     https://api.zoom.us/v2
```

The first address is where the spec is read, and the second is where API calls go. For authentication details, the reference links to a separate file named `authentication.md`.